Forcing someone to sign in to Claude a second time isn't something an app can do through `prompt=login` or `max_age`, because signing in with Claude (beta) doesn't trigger a new sign-in for either parameter. The time of the person's most recent sign-in is still available, though. An app that cares how long ago that happened finds the answer in a claim, and the claim to read is `auth_time`.